To learn how far a colleague got in creating the Anthropic organization for Claude Models on Google Cloud (Anthropic managed), read the button on the Google Cloud console's Claude page. An active organization shows **Open Claude Console**. One that has been created but still awaits an administrator's completion of the organization details form shows **Finish Setup**. The label that starts setup in the first place is **Activate**.